# How to choose the field values for a new federation rule

A federation rule is the Workload Identity Federation (WIF) object that decides which JWTs from your identity provider can be exchanged for a short-lived Anthropic access token. Anthropic validates these fields when you create or update resources, so settle the values first.

1. **Pick a name.** Rules, issuers and service accounts share one constraint on `name`: it must match `^[a-z0-9-]+$` and be 1 to 255 characters long. `nightly-eval-2` passes. `Nightly_Eval` fails on both the capitals and the underscore.

2. **Decide where the rule is enabled.** On create you must supply one of two things. The first is `workspace_id`, a `wrkspc_...` ID naming the workspace whose quota, billing and rate limits apply to tokens minted under the rule. That workspace has to be in the same organization, and the rule's target service account has to be a member of it. The second is `applies_to_all_workspaces` set to `true`, which enables the rule in every workspace in the organization.

3. **Check the lifetime value.** `token_lifetime_seconds` takes an integer from `60` (1 minute) to `86400` (24 hours) and defaults to `3600`. Anthropic rejects anything outside that range at request time.

4. **Write the `match` block.** Its matchers are `subject_prefix`, `audience`, `claims` and `condition`, and an incoming JWT has to satisfy each one you populate. At least one of `subject_prefix`, `claims` or `condition` is mandatory. An empty block is rejected, and so is a block with `audience` alone, as a guard against rules that would accept every token an issuer produces.

If you enable the rule for all workspaces, each call to `POST /v1/oauth/token` must then include `workspace_id` to say which workspace the minted token is scoped to.